An engineer at a logistics firm is writing the access policy for a small service whose job is minting temporary Claude tokens for a route-planning tool. The tool has no AWS identity of its own, so he is unsure where the permissions belong.

On Claude Platform on AWS, they belong to the IAM principal (the AWS identity) whose credentials generate the short-term API key. That principal needs the permissions for API key authentication. These are the same permissions that principals signing requests with SigV4 need, plus one action that allows API key use:

- `aws-external-anthropic:CreateInference` on the workspace
- `sts:GetWebIdentityToken`
- `sts:TagGetWebIdentityToken`
- `aws-external-anthropic:CallWithBearerToken`, the additional action

He grants all four to the minting service's principal. Should a call return a 403 `permission_error` naming either STS action, the fix is to grant both STS actions to the IAM principal that the error message names.